**MCP notifications and polling efficiency**

Model Context Protocol (MCP) notifications improve efficiency by telling an MCP client when an update has occurred on a server, which lets the client poll less often. Polling here means repeating a request such as `tools/list` to check for changes. The reduction is not a full replacement. In protocol version 2026-07-28, delivery is best effort: nothing guarantees that every notification is sent or received, particularly across transport reconnects. An MCP client should therefore also rely on polling to keep its results fresh.